`name`, `description` and `input_schema` are the three keys of a `ToolParam` dict, which is how the Python SDK defines a tool for the Claude API. `name` labels the tool, `description` says what it does, and `input_schema` lays out the input it takes:

```python
get_record: ToolParam = {
    "name": "get_record",
    "description": "Get a product or supplier record by ID.",
    "input_schema": {
        "type": "object",
        "properties": {"id": {"type": "string"}},
        "required": ["id"],
    },
}
```

Pass the dict to `client.messages.create` inside the `tools` list, as `tools=[get_record]`.